**I thought Claude analytics only went back 90 days. We need numbers from about five months ago for a report. Are we out of luck?**

No. The 90-day ceiling applies to the **Usage** section of the **Analytics** page in the Claude government organization admin portal, where the selectable window runs from **24 hours** to **90 days**. The **Breakdown** tab, which is in beta, can show days more than 90 days back, so that is where to get your five-month-old figures. One limit remains: each date range on **Breakdown** can span at most 31 days. If your report covers a longer stretch, such as two months, set **First day** and **Last day** for one range, click **Apply**, and repeat for the next range.